A tech lead at a karaoke playlist startup allows only non-experimental API features in production. A teammate proposes choosing where Claude runs and where data is kept, and the lead asks two things: whether the feature is finished, and whether it fits the zero data retention arrangement the company already has.

The feature is data residency on Claude Platform, made up of inference geo (where model inference runs) and workspace geo (where data is stored at rest). Its status is stable on the Claude API, Claude Platform on AWS and Claude Models on Google Cloud (Anthropic managed). It is also eligible for zero data retention (ZDR), with one caveat: restrictions apply to Covered Models, so the team should check whether its model is one of them.

In code, the change is the `inference_geo` parameter, `"us"` or `"global"`, on a Claude 4.6 or later model such as `claude-sonnet-5-6`.